Sourcegraph is a code intelligence company, and the tools it builds let developers search and navigate code across an entire codebase. In 2023 the company introduced Cody, an artificial intelligence (AI) coding assistant. Cody was designed to help developers write code faster and understand code faster. Anthropic's case study on Sourcegraph describes how Cody uses Claude models.